A performance engineer copied the request body from her working Datadog log search, pointed it at request tracing data, and got a `400`.

The shapes differ. According to the `datadog-api` skill in Anthropic's claude-tag-plugins repository, v2 log search uses a flat body, while APM span search wraps its body in a JSON:API envelope of `data`, `type` and `attributes`. For `POST /api/v2/spans/events/search` the body looks like this:

```
{"data":{"type":"search_request","attributes":{
  "filter":{"query","from","to"},"sort","page":{"limit","cursor"}}}}
```

The skill's reference advises that a `400` is a reason to check for a missing or over-included envelope.

When she wants grouped totals instead of individual spans, she calls `POST /api/v2/spans/analytics/aggregate`. It uses the same envelope, and `attributes.compute` and `attributes.group_by` work as they do in log aggregation.